**Extra plugins on install and failed enables in Claude Code**

If installing one marketplace plugin in Claude Code ends with a success message naming additional plugins, those were installed and enabled with it at the same scope. If enabling a plugin fails with a message to install another plugin first, something it needs is missing; had that other plugin been installed and merely disabled, Claude Code would have enabled it too. Both behaviors come from declared dependencies, the plugins that a plugin says it relies on.